Thinking is a Claude Platform feature that gives Claude room to reason through a problem first and answer second. The term refers to the work that happens ahead of the answer. How much of that reasoning appears in the response is up to the developer, who chooses how much to see. What can be shown is a summary in a thinking block, because no `display` value returns the raw thinking.